**Where `gen_ai.conversation.id` gets its value**

In traces from the Anthropic SDK, `gen_ai.conversation.id` is what links separate calls into a single conversation. The SDK fills it with an ID that you supply, such as `conv_42`, and there is no default value. Choose an ID free of secrets and personal data, because it is exported even in `metadata_only` mode as well as in `content` mode. You supply it through the OpenTelemetry option `conversation_id` (Go: `option.WithOpenTelemetryConversationID()`; Rust: `.conversation_id()`; C#: `ConversationId`; TypeScript, Java, PHP: `conversationId`).